A request such as "find all callers of parseConfig across our Go services" can be run as a Sourcegraph search from inside Claude Code. Natural language works for this kind of query, and keyword syntax is accepted as an alternative. The Sourcegraph plugin, listed in the Claude plugin marketplace, provides the command that carries out the search in either form:

```
/sourcegraph:sg-search
```